**Verification Portal approval as the start of coverage**

The Verification Portal takes applications from organizations that have no account team, don't already qualify for Enterprise Frontier Safeguards, and want Claude Opus 5.6 under legacy zero data retention (Legacy ZDR). Submitting an application changes nothing by itself. The organization's existing arrangement covers the model only after Anthropic approves the application, and approval isn't certain, because not every applicant is approved.